**Mean Reciprocal Rank (MRR) @k**

Mean Reciprocal Rank (MRR) @k is the retrieval metric in the Claude Cookbook's retrieval augmented generation (RAG) guide that measures how well a system ranks relevant information. It shows how quickly a user who starts at the top of the retrieved results would find what they are looking for. Values range from 0 to 1. A score of 1 is perfect and means the correct result always comes first, and higher values indicate better ranking.